# A better starting point than a substring check on URLs

A school's timetable agent lets Claude browse two sites. Its filter is `"example.com" in url`, which also passes any address that merely contains that text.

Anthropic's example URL policy for the beta browser toolset (Python and TypeScript SDKs) parses the address instead. A URL policy checks `navigate` URLs. This one is an example, not a production policy. It permits `about:blank`, prepends `https://` when the scheme is missing, and swaps `\` for `/` because browsers read it that way in web URLs. Unparseable input fails. Only `http` or `https` passes, on a listed host or one ending in `.` plus that host.

```python
ALLOWED_HOSTS = ("example.com", "iana.org")
SCHEME_PREFIX = re.compile(r"[a-z][a-z0-9+.-]*:", re.IGNORECASE)


def is_allowed(url: str) -> bool:
    if url.lower() == "about:blank":
        return True
    with_scheme = url if SCHEME_PREFIX.match(url) else f"https://{url}"
    try:
        parts = urlsplit(with_scheme.replace("\\", "/"))
    except ValueError:
        return False
    host = parts.hostname or ""
    listed = any(host == name or host.endswith(f".{name}") for name in ALLOWED_HOSTS)
    return parts.scheme in ("http", "https") and listed
```

The policy raises `ToolError` when this Python helper returns `False`.